`RTMSManager.init` configures RTMSManager, the helper from Zoom's official samples for Realtime Media Streams (RTMS). In the Zoom plugin for Claude's RTMS quickstart, it receives meeting credentials, the media types and a logging level. `RTMSManager.start()` then launches the manager, and `RTMSManager.handleEvent(event, payload)` feeds it each incoming RTMS webhook event.

```javascript
await RTMSManager.init({
  credentials: {
    meeting: {
      clientId: process.env.ZOOM_CLIENT_ID,
      clientSecret: process.env.ZOOM_CLIENT_SECRET,
      secretToken: process.env.ZOOM_SECRET_TOKEN,
    }
  },
  mediaTypes: RTMSManager.MEDIA.AUDIO | RTMSManager.MEDIA.TRANSCRIPT,
  logging: 'info'
});

await RTMSManager.start();
```